Go's session tool runner for Claude Managed Agents, obtained from `client.Beta.Sessions.Events.NewToolRunner`, takes over the execution side of custom tools. It runs each custom tool call that is allowed, it sends the result of that call to the session, and it reconnects by itself. Tool confirmations and the agent's messages are outside its job, so it operates beside the application's event loop. Only the latest SDK should be used, because an older runner can run a denied call.

```go
runner := client.Beta.Sessions.Events.NewToolRunner(runCtx, session.ID, anthropic.SessionToolRunnerOptions{
    Tools:   []anthropic.BetaTool{runTests},
    MaxIdle: anthropic.Ptr(time.Duration(0)),
})
defer runner.Close()
```